Checking dependencies for redundancy is one of the AI-assisted practices in Anthropic's article "Preparing your security program for AI-accelerated offense." According to Anthropic, most large codebases accumulate multiple libraries that do the same job, such as several HTTP clients or several JSON parsers. The duplication gives attackers more opportunity and brings no functional gain. Anthropic's suggested check is to point a large language model (LLM) at a lockfile and ask which dependencies overlap and what migration and consolidation would look like, which it calls a one-hour exercise that often pays off.